Thirty seconds of idleness is the point at which a session lets go of large tool result data, as long as no model request reads that data. A session with Remote Control on is the exception and keeps it. This reduction in the memory held by idle sessions came with release 0.3.329 of the Claude Agent SDK for TypeScript.